**Q: I installed the Claude desktop app ages ago and haven't touched it since. Is that good enough for trying out the MCP server I just wrote?**

Update it first. To test a Model Context Protocol (MCP) server with Claude for Desktop, you need the app installed, and an existing installation should be brought up to the latest version before you begin. Anyone who doesn't have the app yet can get the newest release from https://claude.ai/download.

Having the current version is only the first step. Claude for Desktop also has to be configured for each MCP server you want to use, which you do by adding the server under the `mcpServers` key of `claude_desktop_config.json` and then restarting the app.